# Pull request review: a Kustomize team's token rotation notes for a Claude Enterprise MCP tunnel

The team applies its tunnel stack with Kustomize, and a secrets tool writes the connect token into a Kubernetes Secret. The draft under review says:

> 1. Update the token in the secrets tool.
> 2. Close the ticket.

**Comment 1: name the procedure.** Kustomize counts as a `kubectl apply` install. Like Argo CD installs, these follow the Helm instructions wherever the tool has none of its own. Please state that at the top.

**Comment 2: pick the right Helm path.** There are two. Teams that create the Secret themselves make a new Secret and set its name in `tunnel.connectTokenSecret`. Your secrets tool writes the token, so you keep the existing Secret. Add a check that the Secret really holds the new token.

**Comment 3: the pods need a restart.** The tunnel client reads its connect token at startup. After the check, change `tunnel.tokenVersion` to any new value and apply the change so that the pods restart.

**Comment 4: define "done."** Wait until no old pod remains and every new pod is Ready. Ready means that the pod is connected to Anthropic.

**Comment 5: track expiry.** A tunnel client disconnects soon after its token expires, so add a line for recording the new token's expiry date.

**Comment 6: a note for the day you drop the secrets tool.** On the self-created Secret path, record the old name from `tunnel.connectTokenSecret` before overwriting it. If pods on the new Secret don't become Ready, you keep the old token, set the old name again, and apply that change.